**Our CI pipeline uses a service account that needs access to one Claude Platform workspace. Who is allowed to grant that, and what do they click?**

Two kinds of people can add it: an organization admin, or an organization developer who is also Workspace Admin in that workspace. Workspace Admin alone covers a workspace's settings and members, but adding service accounts additionally requires the organization developer or admin role.

That person opens the Service accounts page in the Claude Console at `platform.claude.com/keys/service-accounts` and selects **Add to workspace**. The option appears in the account's menu and on the account's own page. To confirm the result, filter the list by workspace, which shows the service accounts in that workspace.